**Q: Files aren't database rows, so our agents' files should come through a self-hosted Claude Managed Agents restore untouched, right?**

That assumption would cost you files. Two categories are affected by a database restore:

- **Workspace files.** Any session created since the backup loses its `/workspace` files unless you copy them.
- **Files API outputs.** Outputs written after the backup are lost, so download the ones you need.

Timing matters for the second category. The download has to happen while the new release, meaning the one you're rolling back from, is still running. Collect the Files API outputs before you shut it down, and plan the `/workspace` copy for every session that's newer than the backup.